Before approving a team's plan to write its own protocol library, an architect named Sunita wants to know how many kinds of exchange the library's core must handle, and where to look when the standard grows. The team had planned to comb through every feature description for hidden interaction styles.

The Model Context Protocol (MCP) specification, revision 2026-07-28, narrows that search. All core protocol features are built from its message patterns, the ways a client and server compose JSON-RPC requests, responses and notifications into interactions. This revision has three: Request and Response, Multi Round-Trip Requests, and Subscribe and Notify. A protocol revision that adds a pattern defines it on the specification's message patterns overview page.

Sunita has the team structure the library's core around those three patterns and check that overview page whenever they adopt a later revision.